**Q: Our month-end close is a chain of steps that always happen in order. Can Claude Cowork treat the chain as one thing instead of separate tasks?**

Yes, and this is one of the two common shapes a Claude Cowork plugin takes: an end-to-end process. When work has many sequential steps, you package a skill (a single playbook) for each step into one plugin, and the process runs as one. A monthly-close plugin might hold a skill that pulls the actuals, another that builds the variance table, and a third that drafts the board memo, each a stage in the larger workflow. Any teammate who installs the plugin gets the full process the way you run it.